**Sorting exercise: six sessions from Amara's Tuesday**

Amara is signed in with her Claude Enterprise account all day. The Compliance API returns session transcripts through two endpoint families, local (users' machines and Claude add-ins) and remote (the cloud). Place each session before reading the answer.

1. *She runs Cowork on her laptop to tidy a spreadsheet.* Local. Cowork support is stable.
2. *She starts another Cowork session that runs in the cloud.* Remote. The product is the same, and the place of execution picks the family.
3. *She fixes a bug with Claude Code on her laptop.* Local, and stable as well.
4. *She launches a Claude Code cloud session.* Neither family returns it, unless the session belongs to a project in the new projects experience. Sessions in that experience are remote sessions.
5. *She starts a Claude Tag session in Slack.* Remote, with beta coverage.
6. *Two of her cloud scheduled tasks fire overnight, one in Cowork and one in Claude Code.* The Cowork run is a remote session with the same owner as the task, and its `scheduled_task_id` field identifies the task. The Claude Code run is a Claude Code cloud session, so the session endpoints usually do not return it. They can return it when it belongs to a project in the new projects experience; see the `project_ids[]` filter for that case.

**Maturity key.** The local and remote session endpoints are stable for Cowork, Claude Code, and Claude for Microsoft 365 sessions. Beta coverage applies to Claude Science, Claude in Chrome, Claude Tag, the new projects experience, and the Claude add-ins for Google Docs, Google Sheets, and Google Slides.